A marina operator's software is split in two: a C# app at the harbor office and a Go service that sends berth notices. Both should call Claude on Amazon Bedrock's `bedrock-runtime` endpoint with one bearer token, which stands in for AWS credentials. The developer expected to paste in a bare string and is unsure where the region goes.

The Anthropic C# and Go SDKs each bundle token and region into one object. C# uses a credentials class from `Anthropic.Bedrock`:

```csharp
var client = new AnthropicBedrockClient(
    new AnthropicBedrockApiTokenCredentials
    {
        BearerToken = "your-bearer-token",
        Region = "us-west-2",
    }
);
```

Go uses an `aws.Config` from the AWS SDK, with the token wrapped in a provider:

```go
cfg := aws.Config{
	Region:                  "us-west-2",
	BearerAuthTokenProvider: bedrock.NewStaticBearerTokenProvider("your-bearer-token"),
}
client := anthropic.NewClient(
	bedrock.WithConfig(cfg),
)
```

If either program calls a model numbered 4.6 or lower, its SDK stays pinned to the last major version before API version `2026-10-21`, which those models don't support on Bedrock.